**I'm awful at remembering the little promises I make during the week, like telling my boss "I'll send you a status note." Can Anthropic's Claude Duet app help with that, or is it only about my calendar?**

It can help. Claude Duet, Anthropic's proactive agent for work, keeps track of the things you have committed to, and an update promised to your manager is the very example Anthropic gives. Beyond remembering the promise, Claude Duet can write a draft of that update proactively, without waiting for you to ask for it. The draft comes to you for review, so you read it first and stay in control of what actually gets sent.